Listing every TODO comment in a codebase along with its author takes two kinds of work: searching the files, then looking up git blame for each match. Given the prompt "Find all TODO comments in this codebase and identify who added them" and a JSON Schema for the answer, a Claude Agent SDK agent does the search with the Grep tool, runs the git commands with the Bash tool, and hands back a single schema-shaped object. This is the SDK's TODO tracking agent example, which shows structured outputs working across multi-step tool use in both TypeScript and Python.